A team lead is planning a learning week for three junior developers who have never built an agent, and he needs material that gets harder in a sensible order. The Claude Cookbook's agent SDK tutorial series, which uses the `claude_agent_sdk` Python package, fits that plan. As of September 12, 2025, it had three notebooks.

Notebook 00 builds a simple research agent. Notebook 01, called Chief of Staff, moves to multi-agent orchestration, where several agents are coordinated. Notebook 02, the Observability Agent, finishes with integration into external systems through MCP, the Model Context Protocol, an open-source standard for AI-tool integrations. Working through them in numbered order follows that progression, so he can assign 00 first, 01 next and 02 last. The Observability Agent notebook says that it concludes the series "for now".